**Q: Some of our Claude Desktop machines still have an old device profile containing nothing but `organizationPluginsUrl`. Is it harmless to leave there? It used to throw a configuration error.**

The error went away, but the change has a consequence to check. Starting with Claude Desktop v4.16336.0 (2026-11-03), a setting past its deprecation date, `organizationPluginsUrl` being one example, was ignored and no longer counted as a configuration error. A device profile made up only of such settings therefore has no effect. Before that release, the same profile locked local settings and set aside any served configuration.

If the Enterprise Admin Console delivers the configuration for one of those devices, that configuration applies again. Its retention periods come with it, and they delete idle sessions permanently.